A reviewer at a ticketing startup is trimming an IAM policy for the team's event-support bot. She can't find `RegisterAccountExternalStorage` on the "IAM actions for Claude Platform on AWS" reference page and proposes deleting it as a typo.

The action should stay. A custom policy for setting up Enterprise Frontier Safeguards (EFS), a beta feature on Claude Platform on AWS, must allow these `aws-external-anthropic` actions on `Resource: "*"` even if that page doesn't list them:

* Storage: `RegisterAccountExternalStorage`, `ActivateAccountExternalStorage`, `GetAccountExternalStorage`, `ListAccountExternalStorages`, `UpdateAccountExternalStorage`, and `DeregisterAccountExternalStorage`.
* Programs: `GetAccountPrograms`.
* Workspace policy: `GetAccountWorkspacePolicy` and `UpdateAccountWorkspacePolicy`.
* Compliance API setting: `UpdateComplianceSettings`.

The reference page does list other actions that EFS setup needs, such as `AssumeConsole`, `CreateWorkspace`, and `RegisterKey`, so her policy draws on both lists.